A user has asked Claude Code to spawn teammates, the independent instances that share out a job, and then sees the coordinating session begin implementing the tasks on its own while they are unfinished. Telling it "Wait for your teammates to complete their tasks before proceeding" is the remedy. This behavior sometimes occurs with the lead session in Claude Code agent teams, the experimental feature that `CLAUDE_CODE_EXPERIMENTAL_AGENT_TEAMS=1` enables.